**Q: We already live in Monday.com. I heard crm-autopilot actually prefers it over a spreadsheet for the simple CRM it builds. Is that so?**

Yes, provided you already use it. The crm-autopilot skill in Anthropic's Small Business plugin rates Monday.com as the strongest of three options (Sheets or Excel, Notion, and Monday.com) for its lightweight CRM, the tracker Claude keeps for owners with no CRM. The reasons it gives are practical. Board items act as records, per-column updates work, and both reading and writing are supported. The contact timeline already holds emails, calls, meetings and notes. If the owner is in Monday.com daily, the skill says that maintaining their boards beats building a sheet they will forget to open.